A developer maintains a recipe-planning app whose Claude prompt was written two model generations ago. The monthly bill is too high, so she plans to run her eval against several current models tomorrow and keep the cheapest one that passes.

One job comes first. In an eval-driven cost-reduction search on Claude Platform, she should audit the existing prompt and the request configuration before taking any measurement she intends to keep. Dated prompt content and legacy request parameters corrupt every later comparison, so tomorrow's numbers would partly measure old leftovers.

The audit has two parts. She reviews the prompt for dated content, and she checks each request parameter against the current Claude API surface. The work is cheap and runs once, and it removes noise from all the model and effort comparisons that follow.